After a reorganization, identity engineer Aiko has to set up new access teams, change a few and retire the old ones. She has the plan in a config file and wants a script to apply it.

The Anthropic Python SDK manages RBAC (role-based access control) groups through `client.organization.rbac_groups`, with methods for the full lifecycle.

```python
# client: an Anthropic Python SDK client
groups = client.organization.rbac_groups
groups.create(**create_params)
groups.list()
groups.retrieve(rbac_group_id)
groups.update(rbac_group_id, **update_params)
groups.delete(rbac_group_id)
```

`create` is a POST and `list` is a GET on /v1/organizations/rbac_groups, and `list` returns `SyncPageCursor[RBACGroup]`. The other three act on /v1/organizations/rbac_groups/{rbac_group_id}: `retrieve` uses GET, `update` uses POST and `delete` uses DELETE. Aiko gets an `RBACGroup` back from create, retrieve and update, while delete returns a `DeletedRBACGroup`.